Ibrahim, an IT administrator, sets `ANTHROPIC_BEDROCK_REGION_PREFIX=global` for his team's Claude Code on Amazon Bedrock. That variable picks the inference profile prefix Claude Code tries first. He then notices that some models still go exactly where they went before, including one mapped in settings like this:

```json
{
  "modelOverrides": {
    "claude-opus-4-7": "arn:aws:bedrock:us-east-2:123456789012:application-inference-profile/opus-47-prod"
  }
}
```

This is expected. Claude Code doesn't rewrite Amazon Bedrock inference profile IDs or ARNs that someone configures directly, such as `us.anthropic.claude-opus-5-5`. It also leaves alone the values in `modelOverrides`, the setting that maps a model version to its own ARN. Anthropic-format model IDs are treated differently: they resolve through the same mapping as the `/model` picker.

To move the hand-configured models, Ibrahim edits those IDs, ARNs or override values himself.